The stretch goal in the research lesson of Claude Academy's AI Fluency for Small Businesses course concerns a single key regulatory claim from an AI summary, such as a specific fee, deadline or threshold. The learner asks the AI to track down the original source for that claim. The learner then verifies the source personally and compares how accurately the AI represented it.